Error handling for AskUserQuestion, as advised by the interactive-commands reference of the plugin-dev plugin's command-development skill (anthropics/claude-plugins-official), means that a Claude Code slash command verifies the answers after calling this question-asking tool. Empty or invalid answers lead to an error message, an offer to retry or configure manually, and an exit. Answers that look correct are processed as expected.

```markdown
After calling AskUserQuestion, verify answers received:

If answers are empty or invalid:
  Something went wrong gathering responses.

  Please try again or provide configuration manually:
  [Show alternative approach]

  Exit.

If answers look correct:
  Process as expected
```